To pull the error category, the explanation and the request's identifier out of a Claude API response to a bad `anthropic-beta` value (an invalid beta name, or a beta that the organization can't access), read at two levels. In this Python snippet, `body` is the `400` response's JSON parsed into a dictionary:

```python
body["type"]              # "error"
body["error"]["type"]     # "invalid_request_error"
body["error"]["message"]  # begins "Unexpected value(s)"
body["request_id"]        # for example "req_011CcnGfC9fELffo2EALu4Wd"
```

The category and the explanation are inside the nested `error` object. The identifier is outside it, in `request_id`.